**Case comparison: four applicants, four sets of documents**

What an organization gathers for Enterprise Frontier Safeguards (EFS), Anthropic's beta program, depends on what kind of organization it is. The four cases below apply through the Verification Portal, which serves Claude Platform, Claude Platform on AWS and Claude Models on Google Cloud (Anthropic managed).

**A manufacturer** is the baseline. Its legal team supplies the legal name, addresses, registration country, number and date, and the majority owner with any record of ownership. Its finance team supplies at least one publicly available figure with a source: revenue, valuation, funding raised or number of employees. The person applying adds a government ID and a selfie unless their identity is already verified in the portal.

**A transport ministry** is a public body. It adds a government web page that names it, and it can leave out the finance figure, the majority owner and the registration details. Should the portal ask this agency for a business check, it talks to its account team or Anthropic support before starting the check.

**A state university** is a public university. It provides an accreditation ID as well as a government web page that names it. It can skip the finance figure, the majority owner and the registration number. A private university, by contrast, adds just the accreditation ID and can skip just the registration number.

**An investment fund owned by the same government as the ministry** doesn't inherit the ministry's lighter registration rule. A government-owned or controlled lab, enterprise or fund still gives its registration details, and so does a separate legal entity.